# Decision guide: fixing a totalVI run on CITE-seq data

The totalVI reference in the scvi-tools skill of Anthropic's Bio-Research plugin lists four common problems in CITE-seq (RNA plus surface protein) analysis. Two of them map onto arguments of its pipeline function, `analyze_citeseq(adata_rna, adata_protein, batch_key=None, n_top_genes=4000, n_latent=20)`, which accepts raw RNA and protein counts as AnnData objects and returns the processed AnnData with the trained model.

**If the run hits a memory error,** the stated cause is too many genes. Reduce `n_top_genes` from its default of 4000. This argument sets how many highly variable genes the pipeline selects, with `flavor="seurat_v3"` on the counts saved in `layers["counts"]`, before it calls `scvi.model.TOTALVI.setup_anndata` and trains with `max_epochs=200, early_stopping=True`.

**If batch effects persist,** a `batch_key` is needed. The default is `None`, so name the batch column explicitly:

```python
adata, model = analyze_citeseq(
    adata_rna,
    adata_protein,
    batch_key="batch"
)
```

**If the protein signal is noisy,** background has not been removed. The remedy is `get_normalized_expression` with denoising. The pipeline already runs it after training and keeps the denoised protein in `obsm["protein_denoised"]`, alongside normalized RNA and the latent space in `obsm["X_totalVI"]`.

**If proteins cluster poorly and only a few were measured,** the reference gives no fix and describes the result as normal: "totalVI uses RNA for structure". In the pipeline, neighbors are computed on the joint representation `X_totalVI`, and UMAP and Leiden clustering follow from there.